# How to continue a host's saved Claude Code session in Claude Desktop

On Amazon Bedrock, a Claude Code session that is saved on a Linux or macOS SSH host can be picked up and continued in Claude Desktop.

## Before you start

You need Claude Desktop 6.28899.6 or later. Your device, the host, and the saved session must all use Amazon Bedrock.

## Steps

1. Open **Code** in Claude Desktop and start a new session on the SSH host. Choose the folder that the earlier session ran in.
2. Select the model and effort level that you want. The resumed session keeps whichever ones are selected when you type `/resume`.
3. Type `/resume` in the message box before you send anything.
4. If Claude Desktop asks, select **Trust workspace**.
5. Select a session from the list and send a message.

## Which sessions you can reach

A session is offered only if all of it ran on Amazon Bedrock. Claude Desktop leaves out any session that holds a reply from another provider, and any session that was ever opened under a Claude sign-in.

Your administrator's configuration also limits what you can list or select:

* `sshHostAllowlist` names the SSH hosts that are allowed. Sessions on a host that it doesn't allow can't be listed or selected.
* `allowedWorkspaceFolders`, if it is set, limits the folders. What counts is the folder's real location on the host, and a folder whose real location is outside the list is unavailable.
* An empty `allowedWorkspaceFolders` list makes every folder unavailable.